The snow has melted, and a ski-rental shop's developer is switching off the agent that reconciled boot and binding inventory all winter. She stops her scheduler and assumes that the record of each run will expire by itself before next season.

That assumption is wrong for Claude Managed Agents, the beta product her agent uses. Each run took place in a session, where Claude used built-in tools such as `read`, `edit` and `bash` autonomously. A session is a stateful resource, and its transcript persists until the developer deletes it. Turning off the scheduler stops new sessions from being started, but it is not a deletion.

She therefore has a decision to make. If she wants the winter's transcripts around for November, she leaves them alone. If she wants them gone, she has to delete them herself.